The asset-comps writing style guide in Anthropic's anthropics/life-sciences repository lists seven categories that Claude must always cite with an inline link:

- quantitative data (patient numbers, efficacy metrics);
- clinical endpoints and results (response rates, mean changes, p-values);
- development status (who is developing what, at what stage);
- publicly reported sales and market share;
- dates and timelines (approval years, trial completion estimates);
- patent numbers and expiry dates;
- safety data (adverse event rates, discontinuation rates, black box warnings).